A larger team is often read as career progress, and leading engineers is commonly taken to mean managing people. That is the view a claude.com webinar listing describes before it introduces Ryan Law, who left the post of Head of Engineering at Grab to return to work as an individual contributor (IC). Because his move ran away from management, the listing calls it a less common route. The event is the guest lecture "Back to Individual Contributor (IC)".